**Is there a list of models that can't take search results?**

*I remember newer Claude features often being limited to a few models. Which ones should I avoid for `search_result` blocks?*

None need avoiding. Search results, the content blocks that pass your own source-labeled text to Claude, are available on every model, and each listed pairing of API and platform has the status Available for all models.

What varies is the API a platform lists. The Messages API supports search results on all seven platforms. Managed Agents support is listed for the Claude API, Claude Platform on AWS and Claude Models on Google Cloud (Anthropic managed). One model-related caveat concerns data handling and not availability: the feature's zero data retention eligibility has restrictions for Covered Models.